`BetaDeletedTelemetryDestination` is the object that the Claude API's beta Delete a Telemetry Destination endpoint returns with a 200 response to confirm that a destination was deleted. It has two fields. The `type` field is set to `"telemetry_destination_deleted"`, and the `telemetry_destination_id` field is a string with the ID of the deleted destination, in the form `tdst_...`. The example below shows a placeholder in place of a real ID:

```json
{
  "telemetry_destination_id": "telemetry_destination_id",
  "type": "telemetry_destination_deleted"
}
```